Helping law firms and in-house legal teams get their work done more efficiently is the purpose of one small European company profiled among Anthropic's customer stories. Its business is legal technology powered by AI, and the product listed in its profile is the Claude Platform. That company is Legora, and the profile's headline reads "Legora helps lawyers work more efficiently with Claude."